**Our container comes with nvm pre-installed and we get Node through it. My understanding is that Anthropic's Claude Code devcontainer feature will just use the Node we already have. Is that so?**

Yes, that is how it works. In a container with nvm pre-installed, the claude-code feature from Anthropic's anthropics/devcontainer-features repository uses the existing Node.js installation. The feature, which installs the Claude Code CLI globally, can be added directly to devcontainer.json with no separate Node.js feature alongside it:

```json
"features": {
    "ghcr.io/anthropics/devcontainer-features/claude-code:1": {}
}
```

The Node.js that your nvm-based container already has is the one that meets the feature's Node.js requirement.